The `traces/` directory under `.claude/hillclimb/<flow>/` holds the transcripts of an eval built with `/claude-api build-eval`. It can be committed together with the runner, inputs and grader, but doing so is worth it in one case only: the transcripts themselves are evidence that the user wants in the repo. Otherwise the recommended commit applies, which treats transcripts as output to keep out and ignores them with `**/traces/` in `.gitignore`.